**Q: Once my Claude Code prototype works, I assume production means writing my own agent loop from scratch?**

The Outtake team advises against that. Their best practice for matching a harness to the workload, from Anthropic's July 22, 2026 article, is to validate assumptions fast in Claude Code and then graduate to the Claude Agent SDK when you need lower-level control over memory, context and sessions. Their wording is direct: "Don't rebuild the agent loop yourself." Outtake took this route with the Recon Agent, its autonomous cyber investigator. Skills and patterns carried over from Claude Code, so the team kept its velocity while gaining tighter control over the agent's memory, context and file system.